Tomás copied an example curl command for listing the jobs in his environment, saw the variable `$ANTHROPIC_API_KEY` in it, exported his usual Claude API key, and ran it. The request was refused, although the same key works for his other calls.

The cause is the kind of credential. The beta List Work Items endpoint of the Claude API, `GET /v1/environments/{environment_id}/work`, accepts the environment key as a bearer token and rejects a Claude API key. The variable name in the example is misleading here: whatever the variable is called, the value in the `Authorization: Bearer` header must be the environment key. Tomás renames it in his script to avoid repeating the mistake:

```bash
curl https://api.anthropic.com/v1/environments/$ENVIRONMENT_ID/work \
    -H 'anthropic-version: 2026-10-21' \
    -H 'anthropic-beta: managed-agents-2026-04-01' \
    -H "Authorization: Bearer $ENVIRONMENT_KEY"
```

On Claude Platform on AWS or Claude Models on Google Cloud (Anthropic managed), that platform's credentials are used instead.